**Four places a desktop session can run**

A Claude Code session can work on your own computer, run in the cloud and continue after the app closes, execute on a remote machine over SSH, or, on Windows, live inside a WSL 2 distribution. These correspond to the Local, Cloud, SSH, and WSL entries. You pick among them with the environment selector, located under the prompt box in the Code tab of the Claude desktop app.